A plugin author at a semiconductor company files a bug: the internal catalog shows a title and summary that appear nowhere in their `plugin.json` manifest.

The catalog is passing along what the Claude Enterprise Plugins API returns, and two rules explain the gap. First, a plugin synchronized from Git also has an entry in `marketplace.json`, the file that lists the marketplace's plugins. That entry sets `name`, and it can set `displayName`, `description`, and `version`, which the API exposes as `display_name`, `description`, and `manifest_version`.

Second, `description` can be the full description of one of the plugin's skills rather than the manifest's. It can then exceed the 500 characters that an uploaded manifest allows, and it can differ from `.claude-plugin/plugin.json` in the downloaded files. The author should check the marketplace entry and the skill descriptions.